**Getting an MCP server's tools in Python**

To learn which tools a Model Context Protocol (MCP) server offers, a Python application asks the client session, the connection object from the MCP Python SDK. The session's built-in listing call produces a result object, and the tools themselves are in `result.tools`. A custom client class can wrap those two steps in one async method:

```python
async def list_tools(self) -> list[types.Tool]:
    result = await self.session().list_tools()
    return result.tools
```

Callers receive the list of `types.Tool` items and not the whole result. The wrapper shares its name, `list_tools`, with the session function it calls.